Anthropic's Enterprise AI Transformation Guide for Life Sciences advises organizations to build regulatory compliance into their AI architecture from day one. It gives two reasons. First, AI governance in life sciences has to address frameworks that other industries never encounter. Second, retrofitting compliance after a system has been deployed is costly and sometimes impossible without rebuilding.